For most models, cache-read tokens aren't counted against input-token limits, so they don't belong in a request for more capacity on Claude Models on Google Cloud (Anthropic managed). Estimate per-minute peaks for input (without cache reads) and for output; a day's total is the wrong figure. Enter both under **Peak tokens per minute** in the Claude Console's **Request higher limits** form. Each chosen model is requested at those numbers, and an exception for a particular model goes in the field that describes the use case.